The Slack × Claude Managed Agents quickstart bridge (`managed-agents/slack` in the anthropics/claude-quickstarts repository) starts a fresh Managed Agents session for each Slack @mention. The mention arrives at `/slack/events`, and the bridge calls `sessions.create` with routing metadata. As the production notes in its `skill.md` put it, there is "no memory across turns": the agent answering a second mention does not carry over the earlier exchange. Threaded conversation is listed there as a change to add, by reusing a session.